**Unlink emails in Linked billing**

Unlink emails go from Anthropic to a customer's Admin and Billing members when a Linked billing connection ends. Linked billing is the Claude Platform beta feature in which a customer's Claude organization pays for an app's usage. Exactly two endings trigger the email. One is the customer unlinking the app, and that message does not name the member who did it. The other is the app's back end ending the connection through the API. Delivery of these emails is not guaranteed.